**Can someone walk me through the order of events when Claude picks up a custom Skill? Use a PDF example, please.**

Agent Skills (directories of instructions and files) load progressively. Take a custom Skill named `pdf-processing`, which is separate from the pre-built `pdf` Skill, on a supported model such as `claude-opus-5-5`.

1. At startup, the system prompt holds only the Skill's name and description. The description begins "Extract text and tables from PDF files, fill forms, merge documents."
2. The user asks, "Extract the text from this PDF and summarize it."
3. Claude makes this call, which loads the instructions into context:

```
bash: cat pdf-processing/SKILL.md
```

4. Claude completes the task by following those instructions.

The body of `SKILL.md` is absent from the context window until step 3.